**Our AWS admin asked which IAM actions to allow for the Claude spend-reporting job. What do I tell her?**

Ask for `ListAccountUsage` and `ListAccountCost`. On Claude Platform on AWS, those are the actions through which AWS IAM authorizes requests to the usage and cost endpoints of the beta Usage and Cost Analytics API. No Admin API key is involved: the job points at the Claude Platform on AWS base URL and uses that platform's authentication.

Plan for regions as well. A request returns data only for the workspaces in the AWS region of the endpoint it was sent to. To report on the whole organization, the job must call each region's endpoint.